**I went through our Activity Feed for a save that got refused yesterday and found nothing. Is logging broken?**

Logging is behaving as designed. When the Security posture page in claude.ai refuses to save an attestation because its comment is hidden from your organization or couldn't be loaded, the Activity Feed records no activity for that attempt.

The attestation is also left as it was. If you selected a new value, the old one still stands, and if you were renewing, the end date has not moved. An attestation with an end date therefore still ends when that date arrives.

Clearing is different: the Activity Feed does record a clear, although the activity does not indicate that a comment was deleted.